**The numbered example tags in a multi-shot summarization prompt**

`<example1>`, `<original1>` and `<summary1>` are the XML tags that hold the first example in the multi-shot prompt of the Claude Cookbook guide "Summarization with Claude" (August 2024). The outer tag groups one pair, the `original` tag carries the document, and the `summary` tag carries its sample summary. Examples 2 and 3 repeat the pattern with their own numbers. All three follow one introductory line in the Python f-string sent to `claude-sonnet-5-5`:

```python
prompt = f"""Summarize the following text in bullet points. Focus on the main ideas and key details:
{text}
Do not preamble. Wrap your entire summary in <summary></summary> tags.
Use these examples for guidance in summarizing:
<example1>
<original1>
{document1}
</original1>
<summary1>
{sample1}
</summary1>
</example1>
<example2>
<original2>
{document2}
</original2>
<summary2>
{sample2}
</summary2>
</example2>
<example3>
<original3>
{document3}
</original3>
<summary3>
{sample3}
</summary3>
</example3>
"""
```